With an empty project folder open, Kwame, a contractor for a chain of fitness studios, wants to know what to decide before writing any handler code for his Zoom server.

The `rivet-sdk` skill in the partner-built Zoom plugin for Claude gives a common lifecycle pattern for Zoom Rivet, the Node.js server framework for Zoom integrations. Its first step is to choose the modules and an auth model for each module. The four options it lists are Client Credentials, User OAuth, S2S OAuth and Video SDK JWT. Kwame makes this choice module by module, not once for the whole server.

The second step is to instantiate the client or clients. Each is given credentials, a webhook secret and a per-module port. Registering event handlers comes after that, as step three.